An insurance comparison site is switching mapping vendors. Claude's Slack setup for the quotes team needs a new credential, the old vendor's domain blocked, an extra GitHub repository and revised guidance. The developer would rather put all of this in the migration script than file four requests with an admin.

The team's access lives in a Claude Tag Bundle, a named set of access with optional instructions. With the Claude Tag API, which is in beta and for Claude Enterprise organizations only, a script can attach or detach a Bundle and change parts including its instructions for Claude, GitHub repositories, the plugins it loads, credentials for outside services, and allowed and blocked domains. The instructions change looks like this in Python:

```python
import anthropic

client = anthropic.Anthropic()

bundle = client.beta.organization.claude_tag.bundles.update(
    "capp_011CZkZjLP1cWxj5EtMmdgbq",
    instructions="Use the new mapping vendor for address lookups.",
)
```

Only sessions that start after the update get the new text.